# Audit Checklist: Five Searches to Run on an Agent Codebase

Preserved thinking on the Claude API lets a replayed `thinking` block verify only when the conversation before it is unchanged. Code that quietly edits old history tends to look alike from project to project, so a text search finds much of it. Each item gives the word the API's diagnosis header reports.

1. **Truncation applied to earlier tool output.** Trimming or clearing a `tool_result` after it was sent reports `tool_results_rewritten` (kind `blocks_modified`). Limit the output before it first goes out. Clear it later with server-side context editing (`clear_tool_uses_20250919`, beta `context-management-2025-06-27`). A client-side prune belongs only at a declared boundary and must be a pure function of the growing history.

2. **Input normalizers and `to_dict` on tool calls.** Re-encoding an old `tool_use.input` reports `tool_use_rewritten` (kind `blocks_modified`). Send the input back as it arrived, and normalize a separate copy for running the tool.

3. **`from_dict`, `to_dict`, `.strip()` and JSON re-encoding of history.** A lossy trip through your own message classes shifts interior whitespace, number formatting, keys or trailing text across many blocks, and reports `reserialized` (kind `blocks_modified`). Keep the wire JSON and replay that.

4. **Regexes that strip reminder tags, and inject-then-strip helpers.** A text block placed in a user turn and removed on the next request, or added after the fact, reports `reminder_stripped`, `history_block_stripped` or `block_inserted` (kinds `blocks_removed` / `blocks_inserted`).

5. **Anything that can lose a thinking block.** Look for filters on `type == "thinking"`, serializers that drop unfamiliar block types or skip empty `thinking` blocks, a custom stream parser that misses the `signature_delta`, and unrecorded strip-and-retry. These lead to the kinds `predecessor_missing` or `predecessor_reordered`. A serializer that retains the block but deletes its empty `thinking` field produces a 400 instead.